Back from leave, Yusuf, a mobile developer, launches Claude Code and gets `Your Claude session has expired` instead of a prompt.

On a Team or Enterprise claude.ai login saved by the Claude Code CLI or the VS Code extension, Anthropic usually requires the organization's server-managed settings (the policy that Owners set in the claude.ai console) before a session starts. This requirement takes precedence over the normal launch behavior. A startup message containing `before a session can start` or `Your Claude session has expired` means it applies.

Two cases in which it blocks a developer:

- The sign-in has expired. Yusuf fixes this by running:

```
claude auth login
```

- Claude Code has neither the settings nor a recent cached copy. He should then check that the machine can reach `api.anthropic.com`.